**`betaMemoryTool`, `BetaMemoryToolHandler` and `BetaAbstractMemoryTool`**

`betaMemoryTool` is the TypeScript SDK's helper for connecting the Claude API memory tool, Claude's persistent file directory, to storage of your choice. Java offers `BetaMemoryToolHandler`, which you implement. Python and C# offer `BetaAbstractMemoryTool`, which you subclass. All four SDKs' helpers handle the tool interface and the tool-use loop, the cycle of running Claude's request and returning the result. The backing store can be files on disk, a database, cloud storage or encrypted files. The helpers live in each SDK's beta namespace.